A technical writer asks Claude Code to read pages from an old vendor website that sometimes goes quiet for a long stretch before sending anything. After updating, she notices those fetches are abandoned sooner than they used to be, and she wants to let the slow site take its time.

The cause is a change in Claude Code 2.1.336. WebFetch, the tool that retrieves web pages, now gives up after 30 seconds with no data from a site, instead of a minute or more. The environment variable `CLAUDE_CODE_WEBFETCH_SILENCE_MS` changes that limit, and a value of 0 turns it off. To remove the silence limit entirely, she starts Claude Code like this:

```bash
CLAUDE_CODE_WEBFETCH_SILENCE_MS=0 claude
```

She could also set another value to change the limit rather than disable it.